A solo investment consultant has no IT department. The last time she connected two pieces of software, she had to generate a secret code, paste it into a settings file and call support when it failed. She would like her portfolio data in Claude but dreads repeating that afternoon.

Setting up the Addepar MCP connector takes one step: she authenticates with her Addepar account. The marketplace listing states that no API keys or manual configuration are required, so there is no key to generate and no settings file to edit. She chooses "Add to Claude" on the Addepar MCP listing and signs in with Addepar. After that she can ask Claude plain-language questions and get answers grounded in her firm's Addepar data.